A pipeline that creates batches and manages files in Claude Models on Google Cloud (Anthropic managed) is changing workspace resources, and so is one that manages skills or Claude Managed Agents resources. If its identity holds only the read-only `roles/claude.viewer`, it lacks permission for that work. The pipeline doesn't need the administrator role either: `roles/claude.admin` would allow it, but the narrower predefined IAM role that already covers it is `roles/claude.user`.